A failed thread, ended scripts and closed calls, including calls that were waiting on your answer, are the combined effect of a stop that has a cause other than the session budget. In a Claude Managed Agents session with async tools, this rule is specific to the thread of a workflow run. It applies on top of the subagent thread rules, which a run's thread also obeys. Managed Agents is in beta under the header `managed-agents-2026-04-01`.